**`managed-settings.json` for Claude Code on Claude for Government**

`managed-settings.json` is the file form of the managed settings that connect Claude Code 2.1.336 or later to Claude for Government (early access). `forceLoginMethod`, `forceLoginGatewayUrl`, `env`, and every variable shown inside `env` are required. `parentSettingsBehavior` is for devices that also run Claude Desktop. `<claude-for-government-host>` is a placeholder to replace.

```json
{
  "forceLoginMethod": "gateway",
  "forceLoginGatewayUrl": "https://<claude-for-government-host>/gateway-api",
  "env": {
    "CLAUDE_CODE_DISABLE_NONESSENTIAL_TRAFFIC": "1",
    "DISABLE_TELEMETRY": "1",
    "DISABLE_ERROR_REPORTING": "1",
    "CLAUDE_CODE_DISABLE_OFFICIAL_MARKETPLACE_AUTOINSTALL": "1",
    "ANTHROPIC_CUSTOM_HEADERS": "",
    "CLAUDE_CODE_EXTRA_BODY": "",
    "CLAUDE_CODE_EXTRA_METADATA": "",
    "NODE_TLS_REJECT_UNAUTHORIZED": "1",
    "NODE_EXTRA_CA_CERTS": ""
  },
  "parentSettingsBehavior": "merge"
}
```